# Checklist: matching credentials to the platform for Managed Agents Send Events

**Situation:** a curl script that posts events to a Claude Managed Agents session was copied from one platform to another, and you need to confirm that its credential suits the host it now calls. The beta Send Events endpoint is authenticated differently on each platform.

**Host is `api.anthropic.com` (Claude API).** Expect the Anthropic API key as a bearer token, among these four headers:

```bash
-H 'Content-Type: application/json' \
-H 'anthropic-version: 2026-10-21' \
-H 'anthropic-beta: managed-agents-2026-04-01' \
-H "Authorization: Bearer $ANTHROPIC_API_KEY"
```

**Host is `aws-external-anthropic.$AWS_REGION.api.aws` (Claude Platform on AWS).** AWS SigV4 request signing replaces the API key. Look for the signing option, the key pair and the session token:

```bash
--aws-sigv4 "aws:amz:$AWS_REGION:aws-external-anthropic" \
--user "$AWS_ACCESS_KEY_ID:$AWS_SECRET_ACCESS_KEY" \
-H "x-amz-security-token: $AWS_SESSION_TOKEN"
```

**Host is `claude.googleapis.com` (Google Cloud, Anthropic managed).** The bearer value is a Google access token obtained from `gcloud`, and no Anthropic API key is involved:

```bash
-H "Authorization: Bearer $(gcloud auth application-default print-access-token)"
```

**On any host,** check that swapping credentials did not drop the shared headers. The calls for all three platforms send `anthropic-beta: managed-agents-2026-04-01` together with `anthropic-version: 2026-10-21`.

**Confirming success.** A 200 status with a `data` array means the events were sent. A `user.message` event comes back with the `type` and `content` you posted, plus an `id` like `sevt_011CZkZGPp1iBcp4kaQSihUm` and a `processed_at` value like `2026-03-15T10:00:00Z`.